# Listing memories with Terraform: the `anthropic_beta_memories` data source

The Anthropic Terraform provider, installed from the source address `anthropics/anthropic`, manages an Anthropic organization and its Claude Managed Agents resources as code. It is in public beta, and Anthropic warns that breaking changes may require updates to a configuration. Among its data sources is `anthropic_beta_memories`, which lists the memories held in one memory store.

A single argument is required. `memory_store_id` names the store to read from, using an ID of the form `memstore_...`. The smallest configuration therefore looks like this, with the placeholder replaced by a real store ID:

```hcl
data "anthropic_beta_memories" "all" {
  memory_store_id = "memstore_..."
}
```

Five further arguments are optional: `betas`, `depth`, `max_items`, `path_prefix` and `view`. The results arrive in `items`, a read-only attribute list with one entry for each item returned.

Two of the optional arguments concern the request more than the selection of memories. The first is `max_items`, a number that caps how many items are fetched. When it is left unset or set to 0, there is no cap and every item is fetched, which is what happens in the configuration above.

The second is `betas`, a list of strings sent in the `anthropic-beta` header. This data source always sends `agent-memory-2026-07-22` in that header, whether or not `betas` is set. Values listed in the argument are added to that fixed value and to any `betas` configured on the provider itself; they do not replace either.